**Worked example: a payment demand and its supplement**

Suppose an in-house counsel uses the Litigation Counsel plugin (`litigation-legal`), from Anthropic's claude-for-legal GitHub repository, to demand payment from a counterparty called Acme in April 2026.

*Naming the folder.* Each letter's folder name, called a slug, is built as `[type]-[counterparty]-[yyyy-mm]`. Here the type is `payment`, the counterparty is `acme` and the month is `2026-04`, which gives `payment-acme-2026-04`, one of the illustrative slugs in the `demand-letters/` README. The README's other examples begin with `ceasedesist`, `breach`, `separation` and `preservation`.

*Gathering context.* The workflow's first step is `/litigation-legal:demand-intake [title]`. The intake it runs is adaptive, and its output is the file `intake.md`.

*Drafting.* The counsel then runs the second command with the slug:

```
/litigation-legal:demand-draft payment-acme-2026-04
```

With the letter drafted, `demand-draft` assesses how material the demand is, applying a heuristic from the house file `~/.claude/plugins/config/claude-for-legal/litigation-legal/CLAUDE.md`. It then offers to create a matter, which is a tracked entry in the portfolio.

*Revising after sending.* Assume `draft-v1.docx` goes out to Acme and the counsel later needs a supplemental demand. The README's rule is "Never overwrite a sent draft." The counsel therefore leaves `draft-v1.docx` untouched and starts `draft-v2.docx`. Both files remain in the folder, because, as the README explains, the history of versions is itself a useful record.